Banks and other financial institutions, manufacturers and public-sector organizations have had mission-critical systems built and run for them for over 35 years by the IT services and digital transformation arm of LG Group. That business, which had $4.2 billion in revenue in 2025 and employs approximately 7,000 people, is LG CNS, the subject of an Anthropic case study on Claude Code.